Every Monday, the IT coordinator of a university wants to see which of the organization's Slack workspaces have been set up for Claude Tag, with the most recent additions at the top. The List Slack Workspaces endpoint, one of the Claude API's beta organization endpoints, gives him that view:

```
GET /v1/organizations/claude_tag/slack_workspaces
```

It lists the Slack workspaces that the organization owns and that are set up. The results are ordered newest first by `created_at`, so the most recently created entry leads the list and he does not have to sort anything himself. Both conditions matter when he reads the results: the list covers workspaces owned by his organization, and among those it covers the ones that are set up.